The Sumo Logic plugin is an entry in the Claude plugin marketplace, found at claude.com/marketplace/plugins/sumologic-mcp. Its listing carries the label "Anthropic verified" and describes the plugin as "Sumo Logic observability for Claude Code." Claude Code is therefore the product that the plugin extends, and Sumo Logic observability is what it adds there.